After retiring an old itinerary-drafting add-on from Claude in Slack, a developer at a cycling tour operator wants to swap in its replacement by script. The company's Claude Enterprise organization stores its data outside the US.

The swap would use the Claude Tag API, a beta available only to Claude Enterprise organizations. It edits the plugin list of a Claude Tag Bundle, which gives Claude tools in the Slack channels and workspaces it's attached to. Where the data is stored matters here. "Organizations with restricted changes" include ones that store data outside the US, and some organizations in that position can't add plugins to a Bundle.

That affects the order of work. An organization with restricted changes might be unable to add any removed plugin back, so the developer should establish whether additions are possible before removing the old plugin. Otherwise the guides' channel could be left with neither one.